**Troubleshooting the Managed Agents MCP server**

These questions concern the TypeScript MCP server quickstart for Claude Managed Agents, `managed-agents/mcp-server-typescript`, in Anthropic's claude-quickstarts repository.

*Why does Claude Desktop ignore the values in my `.env` file?*
Desktop does not read `.env`, and it does not read your shell's environment either. `ANTHROPIC_API_KEY` and `CLAUDE_ENVIRONMENT_ID` have to be placed in the `env` block of the `managed-agents` entry under `mcpServers`. On macOS that entry lives in `~/Library/Application Support/Claude/claude_desktop_config.json`. It uses absolute paths to `bun` and to `src/server.ts`, and Desktop needs a restart after the entry is added.

*Which tool creates an agent?*
None does. The server operates agents that are already in the workspace. Create and update them with the `ant` CLI, in the Console, or with another quickstart's `./agents/setup.sh`, such as the one in `../slack` or `../chat-sdk`. The single resource the server needs is an environment, defined in `environment.yaml`, since `sessions.create` takes an `environment_id`.

*Why does my tunnel return 421?*
`bun run http` serves the HTTP transport at `http://127.0.0.1:3000/mcp`, and the server replies 421 to every `Host` header it was not told about. Add the ngrok or cloudflared hostname to `ALLOWED_HOSTS`.

*Why won't the deployed container start?*
Check `ALLOWED_HOSTS`. The image sets `HOST=0.0.0.0`, and on a non-loopback host the server does not start until `ALLOWED_HOSTS` names the public hostname. The `Dockerfile` targets Fly, Railway, Render and Cloud Run, where `ANTHROPIC_API_KEY`, `CLAUDE_ENVIRONMENT_ID`, `MANAGED_AGENTS_MCP_TOKEN`, `ALLOWED_HOSTS` and `ALLOWED_AGENT_IDS` are set as platform secrets. TLS is terminated in front of the server.